**Q: What's the difference between `inImmersive` and `inCamera` in Zoom Apps?**

Both are Layers API contexts, in which the Zoom App has taken over the video rendering, but they cover different parts of the display. The Zoom Apps SDK reference in the partner-built Zoom plugin, in Anthropic's knowledge-work-plugins repository, describes these two running contexts (surfaces where an app is loaded) as follows:

- `inImmersive` is a full-screen custom layout that replaces gallery view, and the app is in it after `runRenderingContext`.
- `inCamera` is an overlay on the user's camera feed.

Meeting APIs are limited in each of them. Layers APIs are available in `inImmersive` and are camera-only in `inCamera`.